A user who returns to a paused conversation with an agent may wonder whether the agent's earlier files still exist. With self-hosted Claude Managed Agents on Kubernetes, they do, provided that the session has not ended and has not been idle longer than you allow. The allowance that bounds how long the session's `/workspace` volume remains is the idle limit, and you are the one who sets it.